**If I give a Claude Managed Agents session a goal, isn't the agent simply marking its own homework when it says it's finished?**

Not when you use outcomes. An outcome is a target result for a session, and it comes with a rubric. A separate grader, not the working agent, uses that rubric to check the agent's work, and the checking goes on until the target is met.

Suppose the target is a migration guide, and the rubric asks that every renamed function be listed and every example be updated. The grader measures the agent's guide against those criteria, so the agent's own claim of completion is not the test.